**Unique IDs for multiple tool calls**

Tool call IDs keep requests and results paired in the Claude API. When Claude requests several tool calls in one response, each call gets its own unique ID, and you must match those IDs when sending results back. The match is made through `tool_use_id` in each tool result block, the block that reports a tool's output. Because of the IDs, Claude knows which result corresponds to which request even if the results arrive in a different order.